A lock on a tenant-wide group setting in Claude for Government Config reaches the people that the directory group's settings apply to. Those people get the locked value even if their organization has set a different one. While the lock is in place, organizations cannot set their own value for that group. Other people in the same organizations are not affected. The lock is set by choosing **Must use this value** for the group's setting.